**Why a dotted key name does nothing in Claude Desktop on 3P**

Splitting a structured setting into one entry per field, with a name like `inferenceGatewayOidc.clientId`, fails in Claude Desktop on third-party (3P) because dotted names are never read. All the fields have to go together as a whole JSON document under the one key, here `inferenceGatewayOidc`. The same rule covers the other array- and object-typed keys, among them `inferenceModels`, `managedMcpServers`, `allowedEgressHosts`, and `otlpHeaders`.